The Thomson Reuters pilot of Cowork, Anthropic's agentic product for non-technical knowledge work, ran against real systems from the start. The company connected Cowork to systems like Microsoft 365 so that teams could use live documents and spreadsheets, not sandbox examples. CTO Joel Hron explained the reasoning to Anthropic: "the question was not whether it was interesting. It was whether it delivered value under real conditions."